Real-time awareness of a user's edits to a diagram is a feature claimed for one of the plugins on the Claude marketplace. If someone asks Claude for a flowchart and then alters it, the AI sees the alterations as they are made, "building on them, refining them, or using them as a starting point for other tasks." That description comes from the marketplace listing for tldraw.